# Decision Guide: Lead an MCP Group or Moderate the Community?

SEP-2148, the MCP Contributor Ladder (created 2026-01-15, status Final), defines community roles in the Model Context Protocol project that a contributor can hold with Member status, a role on the ladder below Maintainer. Two options suit different strengths.

**Choose Working Group (WG) Lead or Interest Group (IG) Facilitator if you want to coordinate a group's work.** These positions center on facilitation and coordination rather than merge authority, and they do not require Maintainer status. You need:

- Member status at minimum
- demonstrated, sustained engagement with the group's scope
- good facilitation and communication skills
- the ability to represent multiple perspectives fairly

At least two Core Maintainers or one Lead Maintainer must sponsor the group and its leadership. For participation tiers, the decision-making process, meeting requirements and group lifecycle, read the companion proposal, SEP-2149: MCP Group Governance and Charter Template.

**Choose Community Moderator if you want to keep the community healthy, safe and welcoming.** This dedicated role concerns moderation and Code of Conduct enforcement rather than technical contribution. You need:

- Member status at minimum
- demonstrated good judgment and composure in community interactions
- an understanding of the MCP Code of Conduct and community guidelines
- discretion and fairness in sensitive situations

One Core Maintainer or one Lead Maintainer sponsors a moderator.

**If your longer-term goal is technical advancement,** you do not have to moderate first. Community Moderator is a parallel track and is not a prerequisite. Time spent moderating is still valued for advancement to any role, particularly where community judgment matters, and a moderator may be a Member or a Maintainer at the same time.